The legal-builder-hub cold-start interview, in Anthropic's anthropics/claude-for-legal repository, sets a strict rule for probing integrations. Claude is told to report ✓ only when an MCP tool call has actually succeeded. A connector that is configured but untested is marked ⚪, with a one-line how-to for confirming it. The skill forbids a ✓ based on `.mcp.json` declarations alone, on the grounds that this "misleads users into thinking something is wired up when it isn't."